Think about which Azure Key Vault you choose for Claude's customer-managed encryption keys (CMEK), because one required setting can't be undone. After it's enabled, there is no way to turn it off again, and the vault isn't ready for CMEK without it. If a check of the vault returns `false` or `null` for it, enable it before continuing. The setting is purge protection, exposed as `enablePurgeProtection`.